**Fewer launch steps, same starting point**

Some app owners reach launch with fewer steps than others, yet every one of them starts with an app in testing, limited to named test users and held to the testing rules for spend caps. The owners on the shorter route are organizations that receive invoices from Anthropic for API usage and purchase no prepaid credits. Claude Platform calls that arrangement invoiced billing, and it shortens publishing for Linked billing apps in the Claude Platform OAuth beta.